A QA tester at a podcast-recording service is writing test cases for the disconnect feature. The app sends only the short-lived credential when it cancels Zoom access, and he wonders whether the longer-lived one survives and could quietly restore the connection. According to the partner-built Zoom plugin's token-lifecycle guide, it does not survive. When an app revokes a token through `https://zoom.us/oauth/revoke`, the access token, which authenticates API requests, becomes invalid immediately. The refresh token, which obtains new access tokens, also becomes invalid immediately. Every API request made with the revoked token returns 401. His tests can therefore expect a 401 from any Zoom call that uses the old access token right after revocation, and can treat the old refresh token as unusable as well.